**One conversation with a thread per task, or a bundle of chats**

Some claude.ai projects group separate chats, and others run as one continuing conversation where Claude coordinates the work and starts a thread for every task. A Claude Enterprise integration needs no second listing call to see both, since the Compliance API project endpoints mix them in the same list and give them an identical set of fields. The chat-bundling kind is called a classic project. The single-conversation kind belongs to the new projects experience.